Amara, a contracts manager, wants a chance to object before a long review starts on the wrong footing. Her colleague Ben prefers no interruption but still wants to know what was decided.

The `confirm_routing` setting of the `/commercial-legal:review` skill, in Anthropic's Commercial Counsel plugin, supports both habits. With `true`, Claude is told to show this message and wait:

```
I'm going to review this as: [agreement type(s)].

Documents identified:
- [Main agreement title] → [skill]
- [Exhibit A title] → [how it will be handled]
- [Exhibit B title] → [how it will be handled]

Sound right? (yes / no — or tell me what I got wrong)
```

If Amara corrects the routing, Claude applies her instruction and proceeds. With `false`, Claude proceeds silently and logs the routing decision at the top of the review memo, so that Ben can see what was applied.